**The three connector request activities**

`admin_request_created`, `admin_connector_request_resolved` and `mcp_server_created` are the Activity Feed activities that cover connector requests in Claude Enterprise, where the Connectors API is in beta (not available with HIPAA readiness enabled).

- `admin_request_created`: a member asks in claude.ai, and `request_type` is `enable_connector`.
- `admin_connector_request_resolved`: a key approves, or a key or an owner denies.
- `mcp_server_created`: a key's approval adds the connector, or an owner adds it in claude.ai.

An owner's approval normally records only the last of these, so an audit limited to `admin_connector_request_resolved` can miss it.